"Step 2: Clinical Protocol Foundation" is a subskill of the clinical-trial-protocol skill for Claude Code, published in Anthropic's anthropics/healthcare GitHub repository. Its instructions are in `references/02-protocol-foundation.md`. The subskill generates a formal title page and the foundation of a clinical study protocol, meaning Sections 1-6. The framework it produces includes compliance statements, a study summary, an introduction, objectives, the study design and population criteria. The skill's README describes its protocols as preliminary and says they do not constitute official FDA or IRB determination or approval.